An agent's memory edit in a self-hosted Claude Managed Agents session isn't in the memory store the moment the tool call returns. It lives on the sandbox's disk until the worker performs a sync, the step that uploads whatever files the agent changed and brings changed memories from the store down to disk. The delay exists because the agent handles memories with its ordinary working-directory file tools, and `write` and `edit` touch nothing beyond the local copy. Memory stores on self-hosted sandboxes are a beta feature.